**Feedback scattered in three places**

A school principal is filling a deputy post. The interviewers' notes are in her email, the criteria are in a PDF on her desktop, and the plan of who asked what is in her downloads. She wants one summary built from all of it.

Claude Cowork handles this through a working folder. She drags the scorecard export (or pasted feedback), the role's competency rubric and the interview plan into one folder on her machine, then points Cowork at it. A folder for another role might look like this:

```
Hiring / Senior-PM-Growth / debrief
  scorecards-export-ARivera.csv
  competency-rubric.pdf
  interview-plan.docx
```

Cowork reads from that folder and writes the debrief brief, its summary of the panel's agreement, splits and open questions, back to the same place.